Adoption lasts when Claude is already running by the time users sit down in the morning. An organization gets there by giving each person a single scheduled task, so that a weekly report or daily pipeline digest arrives on its own. It also helps to build Claude into working rhythms the company already has, for instance by running weekly pipeline reviews from a digest Claude produced and starting each monthly board deck from Claude's first draft. Anthropic calls this stage of enablement the Habit phase.